The volunteer who maintains a neighborhood library's website has a nagging list of doubts. Pages seem slow, the layout looks uneven, and he can't tell whether all visitors can use the site comfortably. A report of problems alone would not help much, because he would still have to repair each one and test again.

The site auditor in the Build with WordPress plugin for Claude addresses both halves of that job. It checks three things: accessibility, design and performance. According to the plugin's marketplace listing, the auditor goes beyond reporting: "It fixes what it finds, then re-checks until everything passes."

He can start from a prompt that the listing suggests: "Check my site for accessibility and performance issues." With this plugin, asking Claude for WordPress work activates the right skills automatically.